`Drata_getCompany`, `Drata_getEvidence` and `Drata_getVendor` are the three get tools of the Drata plugin for Claude, named for the company, evidence and vendor records they retrieve from the Drata platform. Alongside them, the Claude marketplace listing shows a single lookup tool, `Drata_lookupUserIdentity`, the only one of the plugin's 24 tools whose name uses the verb "lookup".